To bring a personal Claude account into a Team or Enterprise organization yourself, open Claude on the web or Claude Desktop rather than a mobile app, and switch to the organization account through your initials or name in the lower left corner. Team owners who created the organization from their personal account need this switch too, because they may still be signed in to the personal one, where the option is missing. Then go to Settings > Account > Close your personal account. Opening it closes nothing until you confirm.